**Q: I'm debugging my GitHub MCP setup in Claude Code and want a trace of each GitHub tool Claude is about to call. What does the hook look like, and where should it print?**

Use a `PreToolUse` hook with a regex matcher for that server's tools, which are named `mcp__github__<tool>`:

```json
{
  "hooks": {
    "PreToolUse": [
      {
        "matcher": "mcp__github__.*",
        "hooks": [
          {
            "type": "command",
            "command": "echo \"GitHub tool called: $(jq -r '.tool_name')\" >&2"
          }
        ]
      }
    ]
  }
}
```

The command uses `jq` to extract `tool_name` from the JSON that Claude Code sends on stdin. The `>&2` redirect writes the message to stderr, and that choice does two things. It keeps stdout clean for JSON output, and it sends the message to the debug log, which is where you should look for your trace.